About three weeks went into benchmark development and testing, and the first production agents launched two weeks later. That was the timeline at solar installer Freedom Forever, as reported in Anthropic's case study on its permit automation. The team had explored alternatives, including building applications with other agent frameworks, and each showed promise in limited contexts. The one it found easiest to build on was Claude Agent SDK.